**Recording that a clinic deadline was met**

Once a law school clinic student has finished the work behind a deadline, the item should leave the active reports while its record stays in the ledger, `deadlines.yaml`. The legal-clinic plugin in anthropics/claude-for-legal does this by writing `status: completed` and setting `completed_date` to today's date. As part of that step, Claude is told to check with the student that the work was really filed or submitted. The command is the `--complete` mode of the `/deadlines` skill, run with the deadline's id:

```
/deadlines --complete [id]
```